One-off experiments shouldn't add entries to an agent's version history. In Claude Managed Agents, an update that changes an agent creates a new immutable version, which is more than a single trial run calls for. A session can instead swap the model, the system prompt, the tools, the MCP servers or the skills just for itself, through the fields `model`, `system`, `tools`, `mcp_servers` and `skills`. The mechanism is the `agent_with_overrides` type, shown here in Python with `trial_tools` holding the session's complete tool list:

```python
session = client.beta.sessions.create(
    agent={"type": "agent_with_overrides", "id": agent.id, "tools": trial_tools},
    environment_id=environment_id,
)
```